A systems administrator at a publishing house, Olu, has moved services to unusual ports, capped how fast requests can arrive and turned on text-message login codes. He asks whether these steps will hold up against automated AI attackers.

Anthropic's guide on Zero Trust for AI agents gives a warning. It says that mitigations whose value comes from friction rather than a hard barrier degrade significantly against an adversary that can grind through tedious steps at scale. Its examples include extra pivot hops, rate limits, non-standard ports and SMS-based MFA (multi-factor authentication), so all three of Olu's measures are on the list.

The guide explains why: "Agentic attackers have unlimited patience and near-zero per-attempt cost." Under the guide's "impossible, not tedious" test, these controls make an attack tedious rather than impossible.